`cma-egress-ca` names two Kubernetes objects that carry the certificate authority of the egress gateway for self-hosted Claude Managed Agents: a TLS secret in `cma` and a configmap holding `ca.crt` in `cma-server`. The certificate is made with OpenSSL on the P-384 elliptic curve and lasts 825 days.

```bash
kubectl -n cma create secret tls cma-egress-ca --cert=egress-ca.crt --key=egress-ca.key
kubectl -n cma-server create configmap cma-egress-ca --from-file=ca.crt=egress-ca.crt
```

A random gateway key also goes into both namespaces as the secret `cma-egress-gateway-key`, under the key `gateway-key`. Afterward, delete `egress-ca.key`: its holder can impersonate any website to your sandboxes.